**Worked Example: A Refund Request Handled by a Decagon Agent**

Ashwin Sreenivas, CTO and co-founder of the customer support platform Decagon, used a refund to show how Decagon's Claude-powered agents differ from other automation.

*With most automated tools.* By Sreenivas's account, a customer who needs help is usually sent to a generic help article or handed a list of steps to follow. He said that even recent AI-powered tools feel impersonal and put the burden on the customer. Decagon set out to build something closer to a skilled support agent, which grasps the customer's particular situation and takes care of everything.

*With a Decagon agent.* The customer receives no refund instructions to carry out. As Sreenivas described it, the agent does the work:

1. It checks whether the customer is eligible for the refund.
2. It processes the refund through the payment system.
3. It handles all the steps that a human agent would have done.

"It's not just about answering questions - our AI agents actually complete tasks for customers," he said. Anthropic's case study of Decagon reports that end-users resolve issues without human intervention in most cases.

*What the sequence depends on.* Sreenivas called Claude "uniquely skilled at understanding and following intricate, multi-step processes with high accuracy," and said it can work through the nuanced business logic of each company's support processes while catching potential errors before they happen.

*Beyond refunds.* Multi-step work appears in other deployments too. Rippling, a Decagon customer that runs a back-office platform for small businesses, retired its automated decision-tree logic in favor of a Claude-powered agent. That agent walks clients through complex HR and payroll processes while ensuring compliance with local regulations.